**I read privacy policies for a living. I'd expect Anthropic to cite a different legal basis for training models on study data than for ordinary research. Does it?**

It doesn't. The Supplemental Anthropic Interviewer Privacy Policy lists improving the Services and conducting research twice, once excluding model training and once including it, and gives both the same three legal bases: consent (where requested at the point of collection), scientific research, and legitimate interests. Both entries apply to Study Participation Data, the responses, account data, and metadata collected from participants in Anthropic research studies, surveys, or interviews. The legitimate interests described are also identical: evaluating use of the Services and adoption of new features to guide development, and research into the safety, inner workings, and societal impact of AI models.